After an upgrade, every HTTP call from Callum's Model Context Protocol (MCP) client comes back as `400 Bad Request`. He had changed the version string in the request body and forgotten the one in the headers.

The server is doing what MCP 2026-07-28 demands. Each request's `_meta` (metadata) field has a required key, `"io.modelcontextprotocol/protocolVersion"`, that states the protocol version used for that request. On the HTTP transport its value MUST match the `MCP-Protocol-Version` header, and on a mismatch the server MUST answer `400 Bad Request`.

```text
MCP-Protocol-Version: 2026-07-28
```

```json
"io.modelcontextprotocol/protocolVersion": "2026-07-28"
```

Callum fills both places from a single constant. He also handles a separate failure: when a server does not support the version that was requested, it MUST return an `UnsupportedProtocolVersionError`.